### Name and logo rules for "Link your Claude organization"

*Which terms? Link please.*

The Linked Billing Beta Terms: https://www.anthropic.com/legal/linked-billing-terms. That document says how you may use the Claude name and logo on the Linked billing button, the Claude Platform OAuth button that reads "Link your Claude organization" and points to your back-end route that starts the Linked billing approval.

It is easy to grab the wrong link, because the button has the same design as the Claude sign-in button. The sign-in button's use of the name and logo falls under the Linked Identity Terms instead (https://www.anthropic.com/legal/linked-identity-terms).

Claude Platform OAuth is in beta. It might not be suitable for production use, and its endpoints, parameters and behavior can change while the beta lasts.